**Quick one: Python snippet for the change history of just one memory?**

Call `memory_versions.list` with the store ID and filter on `memory_id`. This applies to memory stores in Claude Managed Agents (public beta), where each change to a memory, a single text file in the store, is saved as an immutable version:

```python
for v in client.beta.memory_stores.memory_versions.list(store.id, memory_id=mem.id):
    print(f"{v.id}: {v.operation}")
```

The store ID goes in as the first positional argument, and `mem.id` is the memory's `mem_...` ID. Each `v.id` is a `memver_...` identifier, and `v.operation` says whether that version was `"created"`, `"modified"` or `"deleted"`. The most recent version prints first.